`settings` and `sources` are two objects on both channel and workspace responses in the Claude Tag API, the Claude Enterprise beta for configuring Claude in Slack. Both have the fields `enabled`, `instructions`, `model`, `environment_id`, `guest_policy`, and `reply_mode`. While `settings` holds stored values, `sources` names the level each stored value comes from. A channel that stores only instructions returns:

```json
"sources": {
  "enabled": null,
  "instructions": [
    {
      "type": "slack_channel",
      "slack_channel_id": "slch_011CZkZmRt4vNq8sHbYw2KdX"
    }
  ],
  "model": null,
  "environment_id": null,
  "guest_policy": null,
  "reply_mode": null
}
```